**Is the Files API limited to the larger models?**

*We run `claude-haiku-4-5-20251001` and I remember file uploads being restricted. Also, where does the ID go?*

The Files API is available on every model, Claude Haiku 4.5 included. After an upload you receive a `file_id`, and in the Messages API you reference it inside a `document`, `image` or `container_upload` block instead of sending the content again.

One condition concerns the file type rather than the Files API: referencing a `file_id` works on models that support that type of file. Images are supported on all current Claude models, while support for PDFs and for other file types used with the code execution tool depends on the model. The block must also match the file, or the request returns a 400 error.